**Adding a panel next to the chat**

Jamal does release engineering and keeps a second terminal window open beside Claude Code for reference information. He would prefer a panel that sits directly next to the conversation, and he is comfortable writing TypeScript.

What he wants is a mod. In Claude Code, a mod is a plugin that changes how Claude Code looks and behaves, and adding a pane beside the conversation is one example of what it can do. A mod is made of event handlers written in JavaScript or TypeScript, so Jamal can use the language he already knows.

A mod is a kind of plugin, and a plugin in Claude Code is packaged as a single installable unit. Teams distribute plugins through a marketplace, a catalog that lists plugins and where to fetch each one.